A Java developer at a wholesale bakery has described the JSON shape he wants for emailed orders and built it as an object. What he hasn't worked out is where that object plugs into his call to Claude.

The Claude API's structured outputs feature reads the schema from `output_config.format` and makes the response follow it. In the Claude Java SDK, attaching a raw schema takes nested builders. A `JsonOutputFormat` holds the schema, an `OutputConfig` holds the format, and `MessageCreateParams` receives the config through `.outputConfig(...)`:

```java
AnthropicClient client = AnthropicOkHttpClient.fromEnv();

// schema is a JsonOutputFormat.Schema from JsonOutputFormat.Schema.builder()
OutputConfig outputConfig = OutputConfig.builder()
    .format(JsonOutputFormat.builder()
        .schema(schema)
        .build())
    .build();

MessageCreateParams createParams = MessageCreateParams.builder()
    .model(Model.CLAUDE_OPUS_5_6)
    .maxTokens(1024)
    .outputConfig(outputConfig)
    .addUserMessage("Extract the order: Corner Cafe wants sourdough delivered Friday.")
    .build();

var message = client.messages().create(createParams);
```

Both `OutputConfig` and `JsonOutputFormat` are imported from `com.anthropic.models.messages`. The JSON comes back in the response's text content block.